# Briefing: what the Daily brief agent can reach, and with which credentials

**Subject.** Daily brief, a quickstart in the `managed-agents` folder of Anthropic's anthropics/claude-quickstarts repository, is an agent that reads a user's Slack channels and GitHub pull requests each weekday morning, decides what the user would act on that day, and posts a single short brief to a Slack channel. It holds one credential for each service, and both are kept in the same vault, the container for its credentials on Claude Managed Agents.

**Slack.** The app comes from a link that encodes `slack/manifest.yaml`, with the bot scopes `channels:history` and `chat:write`. Its credential is the Bot User OAuth Token, which begins `xoxb-` and is found under OAuth & Permissions. The bot's only access comes from invitations: the user runs `/invite @Daily brief` in each channel to be read and in the destination channel.

The agent calls Slack with `curl` from the sandbox shell. What it sees in `$SLACK_BOT_TOKEN` is a placeholder. The real token is substituted at egress, as a request leaves the sandbox, and only on requests to `slack.com`.

**GitHub.** Access goes through GitHub's MCP server, using a fine-grained personal access token from the vault. The token covers the repositories the user wants included and carries two permissions, Contents: read and Pull requests: read.

**Warning.** The README says to keep the GitHub token read-only, and gives the reason: "the agent runs every GitHub tool without asking."